Watching what an agent does in Claude Managed Agents can mean two different things. Someone building a live view that must survive a dropped connection deals with reconnecting and removing duplicates, with stream-first ordering, with steering patterns and with several event types; that is the event stream. Someone who wants usage telemetry, traces or logs is looking for what Managed Agents calls observability.